A graduate student named Tomasz is three hours into revising a thesis chapter with Claude when he runs out of room in his current session. His week's allowance is in good shape; it's only the short window that's spent, and his advisor expects the chapter tonight.

If Tomasz's eligible Claude plan has been given a five-hour reset, it fits exactly. A five-hour reset is one type of Claude limit reset, an offer Anthropic gives occasionally, and it puts the five-hour session limit back to full immediately. He can open Settings > Usage in Claude on the web, Claude Desktop, or Claude Mobile, click "Reset for free" under Limit resets, and confirm with "Reset for free." The same button shows on the message that appeared when he hit the limit. The action can't be reversed afterward.